**Q: Every single call writes to Claude's prompt cache and none ever reads. What should I grep for?**

Search whatever code feeds the prompt prefix for values that are new on each request. Claude API prompt caching matches the exact bytes up to each `cache_control` breakpoint, so one fresh value makes the prefix unique every time. Two families cause this:

- Clock calls in the system prompt: `datetime.now()` and `time.time()` in Python, `Date.now()` in JavaScript.
- Random or request identifiers early in the content: `uuid4()`, `crypto.randomUUID()`, or request IDs.

None of these raises an error. When you find one, move it after the last breakpoint, make it deterministic, or delete it if nothing depends on it.